When a user tells Claude, "Get the very latest version of this page," a cached copy from the web fetch tool may not satisfy the request. That situation, along with rapidly changing sources, is the case for turning caching off; elsewhere it should stay on, because skipping the cache makes fetches slower. The switch is `use_cache`, which is `true` unless set to `false`. The tool version must be `web_fetch_20260309` or newer, such as `web_fetch_20260318`.